**Q: Remove User endpoint on the Claude API. What do I pass to say who gets removed?**

You pass the ID of the User, and it goes in the URL path. `DELETE /v1/organizations/users/{user_id}` has a single path parameter, `user_id`, which is a string. Whichever User that ID identifies is the member removed from the organization.

For a User with the ID `user_01WxYzAbCdEfGhJkMnPqRsTu`, the request line would be:

```
DELETE /v1/organizations/users/user_01WxYzAbCdEfGhJkMnPqRsTu
```

In a shell script you can keep the ID in a variable and build the URL as `https://api.anthropic.com/v1/organizations/users/$USER_ID`.